A project coordinator at a credit union is building a plan for an AI agent rollout and needs to state what will exist at the end of each stage, so that sponsors can tell when one stage is finished.

Anthropic's financial services guide to building autonomous AI agents includes an implementation timeline template that pairs four phases with expected outcomes:

1. Technical Foundation is expected to produce secure infrastructure meeting compliance requirements.
2. Pilot Development is expected to produce a validated agent with documented performance metrics.
3. Production Readiness is expected to produce an approved agent in production with monitoring.
4. Scaling and Optimization is expected to produce multiple agents supporting business processes.

She can copy the four phases into her plan in that order and use each expected outcome as the result that sponsors check.